An event planner juggles three conferences and pastes the same venue links and style instructions into every Claude Cowork task. Her workaround is a text file of boilerplate for each client.

Projects in Cowork replace that file. A project is a dedicated workspace that organizes tasks and holds its own files, links, instructions, and memory, so she can keep one per conference. Projects are available to all Cowork users, which means she doesn't need a project-specific permission from an admin.

Her company's owner, on a Claude Team plan, asks whether he can limit who creates them. He can't at this time: projects have no separate admin controls, so owners on Team and Enterprise plans cannot restrict project creation at the organization level.